Marisol, the only in-house privacy lawyer at a furniture retailer, has a list of places where her company's approved practices and its published privacy policy differ. She wants to know which ones can't wait.

The policy-monitor skill of the privacy-legal plugin, in the GitHub repository anthropics/claude-for-legal, sorts such gaps in sweep mode, which compares saved outputs such as Privacy Impact Assessments against the policy. A gap is a REQUIRED update in two cases: the policy makes a commitment that the reviewed output contradicts, or the processing is occurring and the policy has no coverage of it at all. The skill's reasoning is that not updating creates a material misrepresentation.

Marisol runs the sweep with no argument:

```
/privacy-legal:policy-monitor
```

She reads the REQUIRED items first. The skill drafts language for each; she decides on every change.